Returning no diff can be the correct output when train transcripts of a Claude-powered app are analyzed during eval hill-climbing. As an illustration, if a failure behavior costs one point in total and the metric moves about ±3 points by chance, a complete fix would still be indistinguishable from luck. The analyzer subagent is expected to report that instead of writing a change. It can make the comparison only because its prompt states the approximate noise floor, written as ±X, for the target metric.